**Q: Any gotchas at the extreme effort settings on Claude Fable 5.1?**

There are two, one at each end of the effort scale, which trades intelligence against latency and cost. At `low`, Claude Fable 5.1 calls search and retrieval tools less often, so you may see it answer from memory where you expected a search. At `xhigh` and `max`, it can think for longer before it begins writing a long deliverable. The symptoms there are a request that takes a long time or one that hits the `max_tokens` limit, so leave room for the long output at those levels. The default level is `high`; watch for these behaviors when your evals cover the other settings.